**How to spend your first ten minutes in Claude Code**

These steps take a new user of Claude Code, Anthropic's AI coding agent, from an open repository to a first real result.

**1. Start Claude Code on your repository.** You have two routes. In Claude Desktop, open the Code tab and pick the repo. In a terminal, change into the repo and launch the CLI:

```
cd <your-repo>
claude
```

**2. Hand it something real.** Three starter tasks need no setup at all. Replace the bracketed parts with your own file or module names.

- Fix something annoying: *"the test in [file] is flaky — figure out why"*
- Get oriented in code you didn't write: *"walk me through how [module] works"*
- Sanity-check before you push: *"look at my working diff and tell me what looks risky"*

If none of those applies today, choose the bug you have been avoiding and paste in its error message.

**3. Run `/init` once for this repo.** Claude reads the project structure and writes a file named `CLAUDE.md` that records your build commands, architecture and conventions. Every later session in that repository starts from the file automatically, so there is no need to repeat basics such as "we use pnpm, not npm." The step takes about thirty seconds, and each repository needs its own single run.

**4. Keep `CLAUDE.md` short.** The file should stay under two screens long. It works as a cheat sheet for Claude and is not meant to be your project's documentation.